Up to 24 hours can pass between finishing a deployment in the Microsoft 365 Admin Center and users seeing the result, although the wait is usually much shorter. After propagation, users of Excel, Word and PowerPoint find the new entry under **Home → Add-ins**. That timing and location are what the `/claude-for-msft-365-install:setup` wizard gives for the Claude Office add-in, which admins configure with this plugin to call their own cloud instead of Anthropic's API.